A strange bracketed sentence turned up at the end of a plan in the debug view of a museum audio-guide scripting agent:

```text
[Advisor output truncated at max_tokens=2048.]
```

Nobody on the team wrote it. The Claude API added it. The agent uses the advisor tool (`advisor_20260301`, beta), which lets an executor model consult a stronger advisor model, and its tool definition sets `max_tokens` to 2048. When advisor output reaches that cap, the API appends this marker to the advice text, naming whatever cap you chose, so the executor receives the truncation notice in its own context.

Your client can see the marker as well when the advisor returns a plaintext `advisor_result`. To detect truncation on either result variant, use `stop_reason: "max_tokens"` in the result block. Neither the marker nor that field appears unless `max_tokens` is set on the tool definition.